A tools developer is writing a Mod for Claude Code and needs it to call a tool on her team's MCP server. That tool is marked as meant for the app only, and she wants it kept out of the model's view while her Mod uses it.

Claude Code 2.1.353 added an option for this case. An MCP tool is marked app-only with this metadata:

```
_meta.ui.visibility: ["app"]
```

A Mod can call such a tool through `$.mcp.call` by passing the new option:

```
{ asApp: true }
```

App-only tools stay hidden from the model even though the Mod can now reach them, so she gets both of the things she wanted.